Hoping to bring back lapsed students, a yoga studio owner does not want an assistant promising discounts she never agreed to. In the example report for the review-reputation skill, part of Anthropic's small-business plugin, the owner is asked before any win-back outreach (contact meant to regain quiet customers) is drafted:

```
What's on the table for a win-back?

  Something like a discount or a free check-up
  A straight personal note with no offer
  A call from you
```

Ray Okonkwo, owner of the sample business Okonkwo Mechanical, picks the call for Dana R. and a note for the other two quiet customers, M. Alvarez and Bellhaven Apts. He also authorizes a free fall check-up for Bellhaven. The example states the limits plainly: "Nothing is drafted until he says so, and nothing sends until he approves each message."